**A shift with a start and no end**

At a small auto repair shop, a mechanic clocked in at 7 a.m. on Tuesday and never clocked out. The owner, Walt, is rushing to get paychecks ready and wonders whether his assistant will just put in the usual quitting time.

Under the payroll-prep skill in Anthropic's small-business plugin, Claude is told not to do that. The instruction reads: "Never fill a missing punch with an assumed time." A punch is a clock-in or clock-out entry on the timesheet. The skill's reasoning is that a shift with a clock-in and no clock-out has unknown hours, and unknown hours are what gets reported.

Walt therefore sees Tuesday's shift reported as unknown hours, with no estimate based on the mechanic's habits. The real quitting time has to come from the people who know it.